**Turning off the major-version check in the Anthropic C# SDK**

An app that needs to build a client while it still carries a library compiled against another major version of the `Anthropic` package can opt out of the check that arrived with C# SDK release 13.11.0 on 2026-11-19. Opting out removes the `AnthropicException` but not the problem, since such a library may then misbehave and raise no error; upgrading or rebuilding it is the actual fix. To opt out, run this line ahead of any client construction:

```csharp
AppContext.SetSwitch("Anthropic.CheckAssemblyVersionCompatibility", false);
```

The switch's name is `Anthropic.CheckAssemblyVersionCompatibility`.